**Q: I keep mixing up which settings go on the agent and which go on the session when MCP is involved. Is there a simple breakdown for Claude Managed Agents in Go?**

The MCP pattern in the Go SDK's beta Managed Agents API splits eight fields evenly across two calls.

`client.Beta.Agents.New` takes `anthropic.BetaAgentNewParams` with:
- `Name`, such as `"GitHub Assistant"`
- `Model`
- `MCPServers`, each server's name and URL
- `Tools`

`client.Beta.Sessions.New` takes `anthropic.BetaSessionNewParams` with:
- `Agent`, a reference to the agent that already exists
- `EnvironmentID`
- `VaultIDs`, the vaults holding credentials for the MCP server URLs
- `AsyncTools`

Agents are persistent, so make the first call once during setup and store the returned ID. The session call is the one that runs in your request path and reuses that ID.